**Writing types for MCP connector responses. Is a tool result's `content` either text or an image, never both?**

One result can mix them. In Claude's MCP connector (beta, Messages API), the output of a remote Model Context Protocol tool arrives as an `mcp_tool_result` block with the fields `type`, `tool_use_id`, `is_error` and `content`. Under the `mcp-client-2026-11-21` beta header, `content` can hold `text` and `image` blocks together:

```json
{
  "type": "mcp_tool_result",
  "tool_use_id": "mcptoolu_014Q35RayjACSWkSj4X2yov1",
  "is_error": false,
  "content": [
    { "type": "text", "text": "Revenue by quarter" },
    {
      "type": "image",
      "source": {
        "type": "base64",
        "media_type": "image/png",
        "data": "iVBORw0KGgoAAAANSUhEUgAA..."
      }
    }
  ]
}
```

Model `content` as a list of either kind. An image's `source` has `"type": "base64"`, a `media_type` such as `image/png`, and the encoded `data`.